**Troubleshooting: 400 error when continuing a long reply with an assistant prefill**

*Symptom.* A Claude API request meant to extend a cut-off answer fails with a 400 error. The last entry in its `messages` list is an assistant message holding the text generated so far.

*Affected models.* Claude Opus 5.5, Claude Sonnet 5.5, Claude Fable 5.1 and Claude Haiku 5.5, which is to say all current models.

*Cause.* Ending a request with an assistant message is called prefill: Claude is handed the start of its own turn and carries on from there. The Claude Cookbook notebook "Sampling responses from Claude beyond the max tokens limit" (May 8, 2024) used the technique to get past one request's `max_tokens` limit, sending the content of the previous message back as the prefill. Only the legacy Claude Haiku 4.5 (`claude-haiku-4-5`) accepts that prefill. Code copied from the notebook and pointed at any of the four current models is rejected, and the similarly named Claude Haiku 5.5 is no exception.

*First fix: avoid the second request.* The four current models take far larger `max_tokens` values, up to 128K output tokens. Raising the limit on the original call usually yields the whole answer at once, so the continuation step can often be deleted.

*Second fix: continue as the user.* Should the reply still be cut off on a current model, add a new user turn instead of a prefill. A suitable instruction is "Continue exactly where you left off." The request then ends with a user message, so the condition that triggers this 400 no longer applies.